An engineer building a proof-checking pipeline keeps getting polite approvals from her checking agent. She wants a checker that goes looking for errors.

Step 4 of the math-olympiad skill, from the math-olympiad plugin in `anthropics/claude-plugins-official`, sets up that kind of check. Each cleaned solution, meaning a proof with the solver's thinking and false starts removed, goes to a fresh verifier agent. Fresh context means that this agent sees only the problem statement and the cleaned solution. It uses no tools. Its job, in the skill's words, is "to ATTACK, not grade", and it runs specific failure patterns against the proof. Two files support the step: the verifier prompts are loaded from `references/adversarial_prompts.md`, and the full pattern list is in `references/verifier_patterns.md`.